**Suppose the diagnosis is "turn the feature flag back down." What is Claude supposed to hand over under Anthropic's On-Call Kit?**

A plan for a human to execute. The deploy-rollout triage reference in the On-Call Kit (anthropics/oncall-kit) says that a proposal to ramp a flag back down is "a **plan**, not an action." The plan has six parts: the current %, the target %, the step size, the hold time per step, the one metric to watch at each hold, and the abort criterion, which is the condition for stopping. The file's fictional example of an abort criterion reads: "checkout error rate not back under 2% within 10 min of the first step → stop and page the owner". A person carries out each step of the ramp.